Tomasz builds container images that always contain a recent, pinned Claude Code build. His Python agent still validates the installed version each time it connects, and he would rather turn that step off than patch the library.

The Claude Agent SDK for Python has a switch for it. Version 0.1.4 added the `CLAUDE_AGENT_SDK_SKIP_VERSION_CHECK` environment variable. Setting it skips the minimum Claude Code version validation that runs when the SDK connects, a check introduced in 0.1.1. The variable came with a warning: it was recommended only when Claude Code 2.0.0 or higher is already installed, because otherwise some functionality may break. Tomasz confirms that his pinned build meets that minimum and sets the variable in the container's environment. On a machine with an older Claude Code, he would upgrade instead of skipping the check.